**Our plugins are spread over GitHub, a GitLab repo, and a monorepo. Which git options does a Claude Code marketplace entry have?**

A plugin entry in `marketplace.json` can use three git-based source types:

- `github` takes `repo` in `owner/repo` form, plus `ref` and `sha`.
- `url` takes `url`, `ref`, and `sha`, and works for any git repository by URL, so it covers your GitLab repo.
- `git-subdir` takes `url`, `path`, `ref`, and `sha`. It fetches one subdirectory of a git repository with a sparse checkout, which suits a plugin in a monorepo other than the marketplace repository.

In all three, `ref` is a branch or tag and `sha` is a full 40-character lowercase commit SHA. There's no `git` plugin source type; that name exists only as a marketplace source.